# Decision guide: uninstall, disable or neither in the Legal Builder Hub

The Legal Builder Hub plugin, part of Anthropic's claude-for-legal repository, installs community legal skills. When a user no longer wants one of them, three questions decide whether the hub's `/uninstall` command applies.

**Should the files be kept?** Some users want a skill to stop running but plan to re-enable it later, or want to preserve its configuration. For them the `uninstall` skill directs Claude to suggest a different command:

```
/legal-builder-hub:disable
```

Uninstalling is for the other case, in which the user wants the community skill fully removed and says something like "remove this skill". The skill's name is passed to `/uninstall` as its argument.

**Does the skill belong to a core plugin?** The 12 core plugins that ship with claude-for-legal are first-party, and they are off-limits to this command. The test is where the skill lives. If the name resolves to a path inside one of those plugins, Claude is told to refuse.

**Was the skill installed through the hub?** Only community skills that the hub installed are eligible for removal. Claude is instructed to look for the skill in `~/.claude/plugins/config/claude-for-legal/legal-builder-hub/install-log.yaml` and in the installed starter pack table in CLAUDE.md. A skill that is not recorded there is refused, and the user is told.

| Situation | What the skill tells Claude to do |
|---|---|
| The user wants the skill stopped but its files kept | Suggest `/legal-builder-hub:disable` |
| The skill sits inside a core plugin | Refuse |
| The skill is not recorded as installed by the hub | Refuse and tell the user |
| A hub-installed community skill is to be fully removed | Run the uninstall workflow |